An engineering manager keeps hearing scattered complaints from her team about coding with AI agents. Before choosing any tooling, she wants the problems sorted into a short list so she can see which ones a tool claims to handle.

The listing for Matt Pocock's Skills, a plugin in the Claude marketplace, offers such a list. According to the listing, its 21 skills address four core failure modes when working with AI agents: misalignment, verbosity, non-functional code and architectural decay.

Each failure mode is paired with a remedy. Misalignment is met with grilling, which clarifies intent before building. Verbosity is met by building domain language via CONTEXT.md and ADRs. For non-functional code, the plugin offers TDD (test-driven development) and structured debugging loops, and for architectural decay it offers specs, architecture review and codebase design skills. The manager can check each complaint against these four headings.